"How much am I allowed to spend on Claude, why is it that amount, and how much have I used?" A research analyst sends this message to the operations coordinator who administers their company's Claude Enterprise organization, and similar messages arrive from other colleagues most weeks.

All three answers are readable through the Claude Enterprise Admin API. For each member, an admin can read the effective limit, meaning the spend limit that actually applies to that person. The admin can also read where that limit comes from, and the member's spend so far this month. With those three values, the coordinator can tell the analyst the cap, its origin, and how much of it the current month has consumed. Reading them requires an Admin API key with the spend limits scopes, and in a Claude Enterprise organization the Primary Owner is the one who creates that key.